The measured latency search for Claude API workloads proceeds in stages and handles each workload separately. A lever, in this method, is any change that can affect latency. Staging exists for reasons of cost: crossing every lever with every other lever would be unaffordable on any real eval. The search follows a fixed order of steps instead, running from an agreed plan through measurement to a final re-run of the chosen results.